Joseph Feller of University College Cork and Rick Dakan of Ringling College of Art and Design are the professors behind The AI Fluency Framework. They have trained fellow educators and taught the framework to their own students. Their long partnership with Anthropic produced a Claude Academy course that is based on the framework and builds on that experience, titled Teaching AI Fluency.